# Code review: Bash permission rules for a Claude Code project

The proposed Claude Code settings:

```json
{
  "permissions": {
    "allow": [
      "Bash(npm run *)",
      "Bash(git commit *)",
      "Bash(git * main)",
      "Bash(* --version)"
    ],
    "deny": [
      "Bash(git push *)"
    ]
  }
}
```

**`Bash(npm run *)` and `Bash(git commit *)`: approved.** Claude Code will run npm scripts and git commits without asking. Both rules put the `*` after the subcommand, the word that decides what the program does. Claude Code matches the text before the first `*` as written, so those leading words are what limit a rule. For the same reason `Bash(git log *)` allows only `git log` commands, while `Bash(git *)` allows every git command.

**`Bash(git * main)`: please remove.** Here the wildcard occupies the subcommand's position, along with any options before it. The rule matches `git merge main` and `git push origin main`. It also matches `git -c core.fsmonitor=<script> diff main`, in which `-c` makes git run a program that the command names. It doesn't match `git log`. Claude Code warns at startup about an allow rule like this one, with `*` ahead of the subcommand.

**`Bash(* --version)`: please remove.** The leading `*` takes the place of the program, so every program qualifies. `node --version` matches, and so does `bash -c 'echo hi' --version`. The short form `node -v` isn't matched.

**`Bash(git push *)`: approved with a caveat.** The deny rule refuses commands that begin with `git push`. A push phrased differently, such as `git -C . push`, isn't matched by it.